**Signed up for Claude Platform on AWS and ended up with an empty organization. Did I do something wrong? We were already Anthropic customers.**

Nothing went wrong. Every sign-up for Claude Platform on AWS through the AWS Console provisions a new Anthropic organization, and that organization is tied to your AWS account. It stands apart from whatever your company already has with Anthropic. That includes a first-party Claude API organization, and it also includes a Claude Enterprise organization (the claude.ai chat plan), even one procured through AWS Marketplace. There was no option you missed, because in-place conversion doesn't exist: an existing organization can't become a Claude Platform on AWS organization. To use the platform, build out the new organization and move your workloads into it.